**Matching a Zoom bot's needs to plugin skills**

Each job in a Zoom meeting bot maps to a skill in the Zoom plugin from anthropics/knowledge-work-plugins, according to its meeting-bots guide. Looking up a meeting, retrieving the OBF or ZAK join token, or optionally adjusting cloud-recording settings falls to `zoom-rest-api`. Joining visibly, recording raw and reading raw media belong to `meeting-sdk/linux`. Fetching a Zoom-managed cloud recording once the meeting is over is optional and uses `zoom-webhooks`. The fourth skill, `zoom-rtms`, serves builders who want media access without a visible participant bot.